**Q: ChEMBL works in Claude, but I can't see it in Claude Code. What am I missing?**

Claude Code picks up the ChEMBL connector from your Claude account, so check the steps in order:

1. Connect ChEMBL in Claude first. Individual users do this at Settings > Connectors by finding "ChEMBL" and clicking "Connect".
2. Sign in to Claude Code with the same Claude account. Run `/login` to switch accounts, then restart Claude Code.
3. Run `/mcp` and check that the connector appears in the claude.ai section of the list.

If ChEMBL isn't shown there, select "Show unused connectors" at the end of that section. Since it already works for you in Claude, begin with the account match and the restart.